When status lines go quiet partway through a streamed Claude Messages API response, the reasoning may still be running. Reading the silence as a stall would be a mistake. Adding an estimated token count to that stream gives users a continuing sign of progress after the last line. The gap is expected behavior for thinking titles, the beta feature behind `display: "titles"`, which may end earlier than the thinking they describe.